A law-school study app shows students a spinner while its case-summary assistant works, and the developer needs to know every state the job can be in so that no screen is left undefined.

Sessions in Claude Managed Agents have exactly four statuses, arranged in this lifecycle:

```
rescheduling -> running <-> idle -> terminated
```

The two-way arrow is where most of the interface logic sits. A session in `running` has an agent actively doing work. A session in `idle` is awaiting input. When a new event arrives, such as a student's follow-up question, the agent moves from `idle` to `running`, and it returns to `idle` when done. That cycle can repeat through a study session. The spinner maps to `running`. The app also needs handling for `rescheduling`, which follows a retryable error, and `terminated`, which is irreversible.